Request bodies sent by an agent often contain material assembled from whatever it is working on, so allowing a secret to be substituted there opens the larger exposure surface. API keys, meanwhile, are read from a request header by most services. For a Claude Managed Agents vault (beta) credential of type `environment_variable`, where a placeholder becomes the real secret at egress, these two points make header-only substitution the tighter choice. It is configured by enabling only `header` in the credential's `injection_location` object.